Keeping the cached prompt prefix intact while changing Claude's setup during a conversation is possible for both instructions and tools. A new system instruction can be inserted partway through, leaving the top-level system prompt alone, with a mid-conversation system message. To make a tool available or take one away while the tools array remains unedited, Claude Platform provides mid-conversation tool changes.